A freshly imaged workstation at a veterinary scheduling company has nothing set up, and a new hire wants to try having Claude run a slow test job while the conversation continues. Anthropic's async tool loop program, a loop that calls the Claude Messages API directly and runs slow tools in the background, has a short list of requirements. It needs the latest version of the SDK and a credential that the SDK can find. On a personal computer, signing in with the CLI provides that credential, and other kinds of credentials exist too. The C# version of the program adds one requirement, .NET 9 or later. The program comes in five parts, which go in order into one file. Nothing runs until the last part is added, so the earlier parts produce no output to check.